A skill bundle records executable permissions for the programs it contains, since skills can include executables that the agent runs directly. In a self-hosted Claude Managed Agents sandbox (beta), both the `ant` CLI worker and the SDK workers preserve those recorded permissions as they extract the bundle. That handling belongs to the prebuilt workers. Anyone who downloads skills with their own code is responsible for setting the executable permissions.